Dollar amounts for a gateway spend limit can appear in a Claude Code status line once Claude Code and the Claude apps gateway both run v2.1.284 or later. Spend so far is an estimate that the gateway derives from token counts, so don't read it as what you were billed. In the `rate_limits.spend_limit` object, that estimate is `used_usd`, the US dollar limit is `limit_usd`, and `period` says whether the limit is `daily`, `weekly`, or `monthly`.